**The EFS terms decision, by need**

On Claude Platform, the terms for Enterprise Frontier Safeguards (EFS, beta) are either required or optional depending on the goal:

* **EFS:** accept the terms.
* **Enterprise Data Controls:** accept the terms.
* **Only the data retention exemption:** acceptance is unnecessary. This exemption lets an organization that already has Legacy zero data retention use supported Covered Models under it, and eligible **Internal use** organizations receive it whether or not the company accepts.

Acceptance is a step that the company can't undo itself.